Before any financial chart can be drawn, the plotting and data libraries have to be installed and imported. A single command, `pip install matplotlib seaborn pandas numpy plotly`, handles installation. The script then loads four of those five packages (plotly is installed but not imported in the header), adds `Rectangle`, and turns off warning messages:

```python
import matplotlib.pyplot as plt
import seaborn as sns
import pandas as pd
import numpy as np
from matplotlib.patches import Rectangle
import warnings
warnings.filterwarnings('ignore')
```

This setup is Step 1 of Task 4, chart generation, in the initiating-coverage skill of Anthropic's `anthropics/financial-services` repository.